**`context_management` in the token count response**

The `context_management` field appears in the response of the Claude API's beta `POST /v1/messages/count_tokens` endpoint. Its value is either a `BetaCountTokensContextManagementResponse` or null, and it reports on context management applied to the message. Context management is the request configuration that controls how Claude handles context across multiple requests, such as whether function results are cleared. Inside the object, `original_input_tokens` is a number: the token count as it stood before context management was applied.